A head of marketing operations who sells to businesses wants to know which parts of her pipeline other firms have already handed to AI in live use. Cox Communications offers a case. It built a set of multi-agent systems, in which several AI agents share the work, against its B2B (business-to-business) marketing and sales funnel. All are backed by Claude through Amazon Bedrock. They cover lead validation and enrichment, campaign creation and brief execution, and seller enablement. In Anthropic's June 25, 2026 Q&A, Head of AI Eric Pace said: "Those are running in production now and starting to scale." She can compare those three areas with her own funnel, bearing in mind that Pace described the systems as only starting to scale at that date.